`auth` and `agent_token_header` are alternative fields on an agent's MCP server entry in self-hosted Claude Managed Agents, and each makes the server send an agent identity token, a signed JWT naming the agent. With `auth`, which takes `type: agent_token` and an `audience`, the token is sent in place of a vault credential. `agent_token_header` takes an `audience` and replaces `auth` when the MCP server should receive the token and a vault credential together.

```yaml
mcp_servers:
  - type: url
    name: tickets
    url: https://mcp-gateway.example.com/tickets
    auth:
      type: agent_token
      audience: https://mcp-gateway.example.com
```